Each morning a DevOps engineer runs a small shell script that fetches an API key, then copies the result into his terminal before starting Claude Code. He would like Claude Code to call the script itself.

The `apiKeyHelper` setting does exactly that: he configures it to run his shell script, and the script returns the API key.

Two signals tell him when the script misbehaves. If it needs more than 10 seconds to return a key, Claude Code puts a warning notice in the prompt bar with the elapsed time. Seeing that regularly means he should check whether the script can be optimized. If the script exits with an error, times out, or prints nothing, requests fail within three attempts with this message:

```text
Your apiKeyHelper script is failing
```

In that case, the script is what he needs to debug.